**Decision guide: getting Access Transparency for your organization**

Access Transparency is the Claude Platform feature that records human access by Anthropic personnel to your covered content and delivers events through the Compliance API. Find your situation below.

**You want the feature, or you are unsure whether you already have it.** Both questions go to the same place: your Anthropic account representative handles requests for Access Transparency and can tell you whether it is enabled.

**You run a platform that serves Claude to your own end users.** Access Transparency is not available on request for platform deployments. Attaching a customer-managed key can turn it on. Discuss the use case with your Anthropic account representative.

**You do not use customer-managed encryption keys (CMEK).** Access Transparency does not require them. If you adopt CMEK later, safety preservation of content outside your key shows up as its own `cmek_preserve` event on the same feed.

**You want a record covering older data.** Do not count on one. The feature covers human access to content written to the Claude API on or after the enrollment date. Events for earlier content might appear, but retroactive coverage carries no guarantee.

**You hope to narrow what Anthropic may access.** Access Transparency is the wrong tool for that, because it records access without granting or restricting it. Your agreement with Anthropic and the Usage Policies govern the permitted purposes, which stay the same whether or not the feature is enabled.